# Adding the commit-and-push prompt with or without touching repositories

To make every session on a Claude Code self-hosted runner prompt Claude to commit and push, without editing any repository, install on the runner host itself. The runner copies `~/.claude/hooks/` scripts and `~/.claude/settings.json` into each session, so an executable `~/.claude/hooks/stop-hook-nudge.sh` plus the Stop hook settings merged into that file is enough. If you would rather keep the script in a repository, commit it under `<repo>/.claude/hooks/` and point the settings.json command at `$CLAUDE_PROJECT_DIR/.claude/hooks/`. These are the runner-level and repo-level installs. Self-hosted environments are a public beta for Team and Enterprise plans.